**Q: Why would a computer science teacher enter an AI hackathon? What was Maieutic's creator trying to fix?**

Paula Vásquez-Henríquez teaches computer science at Universidad del Desarrollo in Concepción, Chile, and is working on a PhD in Artificial Intelligence on student–AI interaction patterns. In a June 15, 2026 interview with Anthropic, she said that over the past two years she had been seeing more students pass tests without understanding their own code. In her view, autocomplete delivers working code before students finish forming the question, so the metacognitive loop, which she calls "the thinking-about-your-thinking that actually creates a programmer," never closes. "They graduate able to generate code but not reason about it," she said. Maieutic was her response, and it won third place in the Built with Opus 4.7 hackathon.